The Open Targets Platform, which supports identifying and prioritising potential therapeutic drug targets, also integrates relevant annotation information. According to the Open Targets listing in the Claude marketplace, the annotations concern targets, diseases/phenotypes, drugs, variants, GWAS (genome-wide association studies) and molecular QTL (quantitative trait locus) studies, and credible sets. The platform integrates the most relevant relationships among these as well.